On the last day of the month, a staff accountant at a dental supply company has a list of costs that belong to this period but have no invoice yet. He needs an amount, evidence and an entry for each one, and he worries about anything reaching the ledger before his boss has seen it.

The `accrual-schedule` skill in the Month End Closer plugin, listed in the Claude marketplace, is for use during month-end close. It builds the period-end accrual schedule in three steps per accrual: it computes the entry, cites the support behind it, and drafts the journal entry (JE). That JE is a draft for controller approval, not a posting, so the controller approves it as a separate step.